**Q: Do I have to ship all those Visual C++ runtime DLLs inside my Zoom Meeting SDK app for Windows, or can users install something themselves?**

Shipping them is not the only option. You can require users to install the Microsoft Visual C++ 2019 Redistributable instead of bundling the runtime DLLs, and Microsoft's download page is https://docs.microsoft.com/en-us/cpp/windows/latest-supported-vc-redist. The Zoom plugin's deployment guide, found in Anthropic's knowledge-work-plugins repository and based on Zoom Windows Meeting SDK v6.7.2.26830, presents this as an alternative. The same guide says that bundling the DLLs gives you more control and ensures compatibility. If you bundle, copy the DLL set that matches your architecture: x64, x86 or ARM64.